A backend developer knows her Claude API agent's total token count but cannot tell which kind of content is responsible. The Claude Cookbook's context engineering notebook diagnoses this in Python by walking the `messages` list and sorting content by type. String `content` counts as user or task prompts, `tool_result` blocks as tool results, `text` blocks as agent reasoning, and `tool_use` blocks as tool-call records, measured through `json.dumps` of their `input`. A simplified version records character lengths:

```python
import json

buckets = {"prompts": [], "results": [], "reasoning": [], "calls": []}
for msg in messages:
    content = msg.get("content")
    if isinstance(content, str):
        buckets["prompts"].append(len(content))
    elif isinstance(content, list):
        for block in content:
            bt = block.get("type")
            if bt == "tool_result":
                body = block.get("content", "")
                body = body if isinstance(body, str) else json.dumps(body)
                buckets["results"].append(len(body))
            elif bt == "text":
                buckets["reasoning"].append(len(block.get("text", "")))
            elif bt == "tool_use":
                buckets["calls"].append(len(json.dumps(block.get("input", {}))))
```

The largest bucket shows her where context management would help most.